Exam week overloads a university's essay-feedback tool, and some of its Java calls to the Claude API end in an error response. Students currently see "try again in a minute," a delay that the developer simply guessed.

The error response's own headers are readable in the Anthropic Java SDK. Any exception raised for an API error response extends `AnthropicServiceException`, and that class has a `headers()` method. Asking it for `retry-after` returns the values of that header as a list:

```java
try {
    Message message = client.messages().create(params);
} catch (AnthropicServiceException e) {
    IO.println(e.headers().values("retry-after"));
}
```

Another header name can be passed to `values(...)` in the same way. By default the SDK has already retried certain errors, such as 429 Too Many Requests, up to two times, waiting between attempts as long as `retry-after` says or using a short exponential backoff.